The tax-season-organizer skill in Anthropic's small-business plugin has a year-end path, which deals with contractor payments and 1099 preparation for US federal tax. If a connector is unavailable, the skill's CSV fallback names the ledger exports that Claude should request for this path. From Xero, the export is either the 1099 report or a Payable Invoice Summary by contact. From Zoho Books, it is the Payments Made report by vendor.